# Lab exercise: one request, four labels

**Setting.** A hotel collects guest comments and wants each one labelled using structured outputs, the Claude Platform feature that makes Claude's response match a JSON schema sent with the request. Work in Python with Pydantic.

**Tasks.**

1. Decide how many requests are needed to get a category, a confidence score, tags and a sentiment for one comment.
2. Write the schema class.
3. Write the call and print the result.
4. The hotel's other code runs on Claude 4-generation models. List the ones that could serve here.

**Answers.**

1. One is enough. A single structured outputs response can hold all four attributes in one JSON object that matches the schema.

2. Subclass Pydantic's `BaseModel`. The types differ by field: `str` for `category` and for `sentiment`, `float` for `confidence`, and `list[str]` for `tags`, which can hold several labels.

```python
from pydantic import BaseModel


class Classification(BaseModel):
    category: str
    confidence: float
    tags: list[str]
    sentiment: str
```

3. Call `client.messages.parse()`, give the class to `output_format`, and read `parsed_output` from the response.

```python
client = Anthropic()

feedback_text = "Lovely room, but breakfast ended too early."
response = client.messages.parse(
    model="claude-sonnet-4-6",
    max_tokens=1024,
    output_format=Classification,
    messages=[{"role": "user", "content": f"Classify this feedback: {feedback_text}"}],
)

print(response.parsed_output)
```

4. Six models qualify. `claude-sonnet-4-6`, used above, is the Sonnet option, and `claude-haiku-4-5-20251001` is the Haiku option. The remaining four are Opus versions: `claude-opus-4-8`, `claude-opus-4-7`, `claude-opus-4-6` and `claude-opus-4-5-20251101`.